**Q: Can we let staff import history into Claude Desktop only from our own Claude.ai organization?**

Yes. Claude Desktop v2.26454.0 (2026-10-06) added `allowedOrganizationUuids` to the managed key `claudeAiImport`. It is a list of Claude.ai organization IDs. When it is set, users can import history only by signing in to Claude.ai, and only from a listed organization. A sign-in to another organization or to a personal account is refused, and importing from a file or from earlier sessions on the computer is turned off.

The list has limits. It turns nothing on by itself, and it does not affect `automatic3pImport`. Earlier releases ignore it and keep allowing every import they allowed before, so it restricts only devices running v2.26454.0 or later.